# Lecture notes: reading a refused response before retrying it

A refused Claude response holds the information that an application needs to plan its retry. These notes cover fallback credit (beta header `fallback-credit-2026-07-01`), under which a retry on another model that sends the refusal's token is billed at cache read prices that vary by model. The code is for the Anthropic Python SDK.

**1. `stop_details.type` is the gate.** Recovery begins only if `stop_details` exists and its type is `"refusal"`. Every other response passes through as it arrived.

**2. Three signals shape the plan.** In the fragment below, `response` came from `claude-opus-5-5` and `messages` is the original conversation.

```python
details = response.stop_details
if details and details.type == "refusal":
    token = details.fallback_credit_token
    attempts = []
    if token:
        if details.fallback_has_prefill_claim is not False:
            attempts.append(([*messages, continuation(response.content)], token))
        attempts.append((messages, token))
    types = {block.type for block in response.content}
    if types.isdisjoint({"server_tool_use", "mcp_tool_use"}):
        attempts.append((messages, None))
```

A token opens the two retries that carry it. A `false` value in `fallback_has_prefill_claim` withdraws the continuation. A `server_tool_use` or `mcp_tool_use` block withdraws the tokenless retry, because that retry would execute the tools again.

**3. The content also supplies the continuation.** The first retry appends the partial response as a closing assistant message:

```python
def continuation(content):
    blocks = [block for block in content if block.type != "tool_use"]
    if blocks and blocks[-1].type == "text":
        blocks[-1] = blocks[-1].model_copy(update={"text": blocks[-1].text.rstrip()})
    return {"role": "assistant", "content": blocks}
```

Only `tool_use` blocks are filtered out. The trim touches just the final block, and only when it is text; `model_copy` supplies the updated copy.

**4. `model` reports the outcome.** Anthropic's example sends the attempts to `claude-opus-4-8`, stepping to the next one on a 400 error. Afterward, `response.model` names the model behind the response that the application ended up with.